The VideoDB connector helps Claude organize footage in two ways, as its marketplace listing describes. It creates shot lists, with fields such as location, shot size, subjects and activities. It also finds relevant footage across the user's VideoDB library. The listing gives those four fields as examples of what a shot list can hold.